**Decision guide: turning one week-ahead briefing in Claude Cowork into a routine**

The `/start` skill in the Productivity plugin for Claude Cowork walks next week's calendar and writes a brief with context and an agenda for every meeting. After a first run, four follow-up options address four different needs.

**You want your preferences to persist across weeks.** Create a project from the parent folder that holds your Week-of-<date> working folders. The project keeps your agenda format and prep preferences attached, which suits anyone who runs the prep weekly.

**You want the skill itself to follow your standards.** Customize it. A plugin skill is a starting point that you can adapt with your own practices and expertise, and you can also save a task's work as a new skill of your own. One prompt covers both routes: "Make what we've done in this task so far into a skill, or edit the /start skill with my feedback."

**You want the briefing waiting before the week begins.** Use a scheduled task. Either ask Claude to set one up or open Scheduled in the sidebar. A typical setup runs `/start` every Sunday at 5:00pm against Calendar, Slack, Gmail and Drive, and writes the briefing and agendas to a fresh Week-of folder under Planning.

**You want other people to produce the same briefing.** Share your customized `/start`. It carries your skip list, prep tiers and agenda format, so direct reports and an executive assistant create briefings in the same shape. A person covering for you begins Monday with the context you would have had.